**A third-party service I use makes you trade a secret for a token. Can I store the secret in a Managed Agents vault and let the agent's code do the exchange?**

Do the exchange in your own application, then put the resulting token in the vault. With Claude Managed Agents (beta), a vault's environment variable credential shows sandbox code a placeholder and inserts the real secret into outgoing HTTPS requests to allowed hosts. That protection doesn't cover what comes back.

If sandbox code uses the stored secret to request a token, the token arrives unredacted, and the code holds the real value. Fetching it yourself and storing it keeps the token behind a placeholder like any other vault secret.